On Monday morning, a grant writer named Odette opens the desktop app and can't begin any conversation. The connectors she used last week have vanished from the list too, and she fears that her setup was erased.

Her setup is intact. Claude Desktop on third-party (3P) behaves this way when it can't decrypt the saved API key that its connection uses. It shows the banner **Claude can’t read your saved key** and doesn't start sessions. Connectors set in the same saved configuration aren't listed or started until the app can decrypt the key. The saved file stays as it is.

The remedy depends on the cause. If secure storage, such as the macOS Keychain, wasn't available as the app launched, Odette restarts the app once it is. If her login keychain was reset, she enters the key again in the in-app configuration window and then restarts.